Anyone running NVIDIA OpenShell with Anthropic's claude-quickstarts `openshell-policy` quickstart should swap the two policy advisor guide files in `sandbox/openshell-skills` for the matching files from their own OpenShell release. The quickstart carries these files because of a gap under the OpenShell 0.1.2 docker driver, where the supervisor is unable to install the guide at `/etc/openshell/skills/`. What puts them at that path instead is the quickstart's sandbox image, which copies them in.